The error `` `tool_result` blocks must come before other content `` from the Claude Messages API has HTTP status 400 and the type `invalid_request_error`. It arises in async tool requests where text, an image or other content precedes a late result (a `tool_result` that follows an earlier result for the same call). The API sends it back before it calls Claude, so no model response is generated for that request.